A backend engineer for a ferry-ticketing app types "our AWS thing won't connect, please help" into a message draft and hesitates before sending. Whoever reads it would have nothing to look up.

For a cloud account that won't verify or link in Anthropic's Verification Portal, a support request should carry three items: the organization's name, the account's ID, and the exact message that appeared. She should copy the wording as shown, for example “Couldn’t verify access”, and not paraphrase it as "an access error". The ID is that of the cloud account she is trying to link.

The finished request can go to her company's Anthropic account team or to Anthropic support at https://support.claude.com/en/articles/9015913-how-to-get-support.